"Your team's usage of [feature] jumped last month — curious if you're running into [common blocker] at that stage." This template opens a conversation from a jump in feature usage, and a companion template starts from a question that the contact asked in the community. They illustrate a standard under which a strong starter should reference something specific, show homework, open a door without forcing one, and connect to value. The standard and both templates come from the Contact Signals guide in the partner-built Common Room plugin for Claude.